Standing instructions for Claude's oncall work can reach teams without any per-team setup. An admin arranges this with admin-controlled configuration that delivers the instructions and the plugin as one, so both arrive at the same time. The README of claude-tag-oncall, in the anthropics/claude-tag-plugins repository, describes this as the second of two customization routes, next to the route in which a team imports its own runbook doc during setup.